`claude --continue` and `claude --resume` resume Claude Code conversations from where the user left off. They were added in version 0.2.93, which also gave Claude a Todo list that helps it stay on track and be more organized. Version 0.2.100 made db storage optional, with the condition that missing db support disables `--continue` and `--resume`.

```bash
claude --continue
claude --resume
```